**Q: We run one big agent on Claude Managed Agents today. What sort of work is worth splitting across several?**

Multiagent coordination in Managed Agents (beta) fits complex tasks that touch a variety of surfaces, or that break into several well-scoped pieces serving one goal. Three patterns work well:

* **Parallelization:** Run independent subtasks at the same time, such as searching multiple sources or analyzing separate files, and let the agent synthesize what comes back.
* **Specialization:** Send work to agents with domain-focused system prompts and tools, for example a security agent or a documentation agent, in place of one agent loaded with every capability.
* **Escalation:** Bring in a more capable agent or model for the hard subtasks. To consult a model, give the session an advisor, which Amazon Bedrock doesn't offer.